**Q: We're not ready to change the model that does our main work. Could we still use Claude Fable 5.2 just for advice?**

Yes. With the advisor tool, which is in beta, every executor model accepts Claude Fable 5.2 as its advisor. Keep your current executor, the model that consults the advisor, and set the `model` in the advisor tool definition to `claude-fable-5-2`. Since that change edits `tools`, apply it in new conversations.

Check one thing first: a Claude Fable 5.2 advisor returns its advice encrypted. If your code reads the advice text, for example to display or log it, review the advisor tool's result variants before switching.